**Q: I've been ignoring deprecations in the Anthropic Python client for ages. Does the old stuff keep working on version 1?**

Don't count on it. Version 1.x of the `anthropic` Python SDK dropped long-deprecated surface that was still present in 0.x, so code relying on it needs editing when you upgrade.

Two examples are worth searching for. The Text Completions API is gone, and you can find its uses by looking for `completions.create`, `HUMAN_PROMPT`, `AI_PROMPT` and `max_tokens_to_sample`. The `LegacyAPIResponse` class was removed too, which affects imports and type annotations. For the authoritative list of changes, read `MIGRATION.md` in the SDK's repository.